Cache reads and cache writes are treated differently when the Claude API measures growth in an organization's token usage. Tokens served from the prompt cache are left out of the measurement, while tokens written to the cache and uncached input tokens are included. The cache-aware input tokens per minute (ITPM) rate limit uses this rule, and so does the ramp limit, which caps how fast usage on a model can grow.